**Usage and Cost Analytics API: project and project tag breakdowns**

The Usage and Cost Analytics API added two ways to break down usage and cost on December 10, 2026: by claude.ai project and by project tag, a label that classifies usage and cost. These breakdowns launched in beta, and they were limited to Claude Enterprise organizations that have access to project tags.